**Q: My Claude bot gets a message every minute or two, all day, with the same long system prompt. Will I be charged to keep the cache alive?**

Keeping it alive costs nothing extra. Prompt caching on Claude Platform reuses a prompt prefix cached by a recent request, which cuts both processing time and cost. The default lifetime of cached content is 5 minutes, and each use of that content refreshes the lifetime at no additional charge.

At your traffic level, a new request reaches the cached prefix well inside the 5-minute window, so the clock keeps resetting. The case to watch is a quiet stretch longer than 5 minutes, when no request comes along to renew the cached content.